The `examples/gateway/gcp/terraform/` directory in the anthropics/claude-code GitHub repository holds a Terraform version of the Claude Gateway deployment for Google Cloud Run. It is the Terraform equivalent of `../setup.sh`, the script one level up that runs the Google Cloud walkthrough end to end via `gcloud`. With this directory, end-users provision and manage the gateway by running `terraform apply`. Like the other Claude Gateway on Google Cloud files, it is offered as a working example to adapt to one's own environment, and it is not a supported production deployment.